**International expansion planning in the Employment Counsel Plugin**

Anthropic's claude-for-legal repository on GitHub includes `employment-legal`, a plugin for in-house employment law work. Among its skills (instruction files that Claude follows for a given task) is `expansion-kickoff`, which opens an international expansion project for a new country. Its description names the remarks that should prompt its use: "we're hiring in [country]", "expansion to [country]" and "first hire in [country]".

A kickoff covers five pieces of work. It gathers intake, runs EOR vs. entity framing (EOR stands for employer of record), drafts cross-functional questions, surfaces country-specific flags and creates a persistent tracker.

The skill file itself is short, because the substance is kept elsewhere. Claude's first instruction is to read the plugin's configuration:

```
~/.claude/plugins/config/claude-for-legal/employment-legal/CLAUDE.md
```

From that file Claude takes the jurisdictional footprint and the escalation table. The plugin's cold-start interview is where these originate: it asks which states and countries the company has employees in and builds a jurisdiction-aware escalation table.

The second instruction is to load a reference skill called `international-expansion` and run its full workflow. That reference skill holds the detailed EOR vs. entity framework, the cross-functional questions, the briefing templates and the tracker schema. A note at the end of `expansion-kickoff` tells Claude to load it before doing substantive work.

According to the plugin's README, every output is a draft for attorney review and not a legal conclusion. A lawyer reviews, verifies and decides.